Following a merger, two engineering firms want to compare how each has set up Claude Enterprise: roles, groups, settings in force, installed plugins, and connectors. The developer building the comparison expects to request a long list of permissions.

One Compliance API scope on an Enterprise Admin API key covers these items. `read:compliance_org_data` reads organization metadata (names, types, roles, and groups), effective settings, and security posture. It can also call every Plugins API `GET` endpoint and every Connectors API `GET` endpoint, the latter in beta, so the plugin and connector inventories come through the same scope.

It works only while the Compliance API is on. Members' chats and files fall under a different scope, `read:compliance_user_data`, which the comparison doesn't need. An organization owner can select `read:compliance_org_data` on a key for their own organization.